Chess coaches using a game-review tool notice that some analyses don't reflect the reasoning depth the developer configured. Those analyses all came from the backup model, and no error was logged.

The tool uses server-side fallback, the Claude API beta (header `server-side-fallback-2026-07-01`) that retries a refused request on another model. When the fallback answer ignores the effort or thinking setting, the remedy is to set that field on the `fallbacks` entry itself. A value that the fallback model doesn't support drops silently to that model's default.

Overrides can also fail loudly. If the request, with the entry's settings applied, isn't valid for that model, the API returns a 400:

```text
the effective fallback request for '{entry}' is invalid with `fallbacks[].{field}` overridden: {reason}
```

The `{reason}` text says how to change the entry's field.